# Review meeting notes: moving a refactoring agent from Claude Opus 5.6 to Claude Fable 5.2

**Background.** The team's agent restructures a large codebase over long runs. It is built on Claude Managed Agents, the prebuilt agent harness on Claude Platform that runs on managed infrastructure and is the better fit than the Messages API for complex, long-running agents. Anthropic handles the tool loop and multiagent orchestration, and each session retains the history and files. The team uses the Linux container that Anthropic hosts; a self-hosted sandbox is the alternative.

**Current model.** The agent runs on Claude Opus 5.6 (`claude-opus-5-6`). That was a sound first pick, since it is the suggested starting model for most workloads and is aimed at complex projects such as long-running agentic coding and knowledge work. Input costs $4 and output costs $20 per million tokens.

**Problem.** The agent missed the team's eval target. An engineer proposed switching models at once. The group first reran the evals on Claude Opus 5.6 at higher effort, and the scores remained short.

**Decision.** Falling short at higher effort is one of the stated reasons to adopt Claude Fable 5.2 (`claude-fable-5-2`); the other is work that involves demanding reasoning or long-horizon agentic tasks. It is the most capable Claude model, priced at $8 per million input tokens and $40 per million output tokens, which is twice the Claude Opus 5.6 rate on both sides. The team will switch and rerun the evals.

**Caution for other teams reusing these notes.** Where an organization uses zero data retention, the data retention requirements must be checked before choosing Claude Opus 5.6 or Claude Fable 5.2.